The Claude Console agent builder for Claude Managed Agents supports twenty models and is in beta on each: `claude-fable-5-2`, `claude-mythos-5-2`, `claude-fable-5-1`, `claude-mythos-5-1`, `claude-fable-5`, `claude-mythos-5`, `claude-mythos-preview`, `claude-opus-5-6`, `claude-opus-5-5`, `claude-opus-5`, `claude-sonnet-5-6`, `claude-sonnet-5-5`, `claude-sonnet-5`, `claude-haiku-5-5`, `claude-haiku-4-5-20251001`, `claude-opus-4-8`, `claude-opus-4-7`, `claude-opus-4-6`, `claude-sonnet-4-6` and `claude-opus-4-5-20251101`. A developer picks the model while filling in the agent definition, together with the system prompt.